Identifying a streamed Claude event in Go involves asking two questions: what kind of event is this, and, for a content block delta event, what kind of delta does it carry? Plain streaming in the Claude API Go SDK answers each with its own type switch. The outer one is `switch eventVariant := event.AsAny().(type)`, applied to the value from `stream.Current()`, and the inner one is `switch deltaVariant := eventVariant.Delta.AsAny().(type)`.

```go
for stream.Next() {
    event := stream.Current()
    switch eventVariant := event.AsAny().(type) { // first question
    case anthropic.ContentBlockDeltaEvent:
        switch deltaVariant := eventVariant.Delta.AsAny().(type) { // second question
        case anthropic.TextDelta:
            fmt.Print(deltaVariant.Text)
        }
    }
}
```